# Timeline: How Spotify Got from Manual Migrations to Honk V2

This sequence follows the account that Niklas Gustavsson, Spotify's Chief Architect and VP of Engineering, gave Boris Cherny, creator of Claude Code, in an Office Hours conversation. A migration here means moving code to a newer language version, library or API.

**Stage 1: Manual work.** Hundreds of teams carried out the same operation by hand across thousands of components. A single migration ran for many months, and Spotify could finish maybe ten a year. The company was barely staying on supported framework versions, and internal surveys ranked migrations first among the things that annoyed people.

**Stage 2: Fleet management.** Spotify built infrastructure to apply changes across its whole code base. It merged "millions and millions" of automated pull requests (PRs), all produced by deterministic scripts, which apply fixed rules to code or configuration. Because code has an enormous API surface, the approach soon reached a ceiling on how complex a change could be.

**Stage 3: Consolidation into Honk.** Spotify turned to large language models (LLMs). It used an LLM as a judge to check that output was as intended, and it broke problems into smaller parts. Many iterations and internal hacks were consolidated into a tool named Honk. That first version ran on homegrown pieces, not on Claude.

**Stage 4: Wider use.** Honk's first job was to automate code changes and to schedule and orchestrate them over all repositories. Engineers quickly found other uses, such as mentioning it on Slack to have it do a task, and it became much more ubiquitous.

**Stage 5: V2.** On the day of the conversation, Spotify released what it calls V2. Gustavsson put the real count at "V8 or something like that," since the team had not tracked its iterations.